# Exercise: converting coordinates on a downscaled display

**Setup.** Your application runs the Claude API's computer use toolset, `computer_toolset_20260801`, on a 2560×1600 display. It halves every full-display screenshot to 1280×800 before returning it.

**The rule.** Each `coordinate`, `start_coordinate`, and `region` that Claude sends is measured in pixels of the screenshots you returned, counted from the top left. Your code must therefore double them.

**Problem 1.** A `left_click_drag` call arrives with `"input": {"start_coordinate": [200, 300], "coordinate": [600, 300]}`.
*Answer:* press at real pixel (400, 600), drag to (1200, 600), and release. If the optional `text` names modifier keys, hold them during the drag.

**Problem 2.** A `zoom` call has `"region": [100, 200, 400, 350]`, the top-left and bottom-right corners.
*Answer:* capture real pixels (200, 400) through (800, 700) at full resolution. Return only that area, scaled to fit inside your usual 1280×800 with its aspect ratio intact. By contrast, `screenshot` takes `{}` and returns the entire display.

**Problem 3.** Directly after that zoom, `mouse_move` arrives with `"coordinate": [250, 275]`.
*Answer:* move to (500, 550) without clicking. Zooming never changes the frame of reference, so the point belongs to the full screenshot and not to the zoomed image.

**Problem 4.** Next comes `left_mouse_down` with `{}`.
*Answer:* nothing needs converting. This member presses the left button where the cursor already sits, and `left_mouse_up` releases it the same way. Combined with `mouse_move`, which also serves for hovering, the pair handles drags that `left_click_drag` can't express.

**Problem 5.** A `cursor_position` call with `{}` arrives while the real cursor is at (1024, 768).
*Answer:* convert in the opposite direction and reply with text such as `X=512, Y=384`.